`PGSSLMODE=require pg_restore` is the receiving end of the pipe that loads a backup into self-hosted Claude Managed Agents on Kubernetes, with `age` decrypting the backup on the sending end.

```bash
age -d -i cma-backup.agekey cma_server-<old-version>.dump.age \
 | PGSSLMODE=require pg_restore -d '<connection-string-for-restored-database>' --no-owner --exit-on-error
```

The `pg_restore` binary must have the same major version as the database server. Edit the connection string so that it names `<database>_restored`, contains no password (the command prompts for one), and points any certificate path at a copy on the machine where the command runs.